`allowedEgressHosts` is the Claude Desktop key that produces the network sandbox for shell commands in Code sessions. Where that sandbox is running, network access is restricted to the hosts in the list. The list has no built-in pass for an organization's own services: if a shell command or an HTTP hook calls the inference provider, `api.anthropic.com`, or the organization's OTLP collector, that host has to be listed.